An on/off switch labeled "limit spending" sits in the dashboard of a concert ticketing company's event-blurb writer. Flipping it back on works for some objects and returns a 400 error for others.

The switch drives budgets in Claude Managed Agents (beta), where deployments and sessions follow different rules. A deployment's budget, the cap copied to each session it starts, can be cleared and set again later. Clearing is `"budget": null` in JSON, `budget=None` in Python, `budget: null` in TypeScript, `budget: nil` in Ruby, and `--budget null` in the CLI.

For a session, removal is one-way. Re-adding a budget after removal fails with 400, and so does adding one to a session created without a budget. The switch suits deployments only; a session that should stay capped gets a changed `max_list_cost` instead.